**Q: Our Claude API chat app summarizes old turns and keeps the last few verbatim. We never touch the recent turns, so their thinking should stay valid, right?**

It won't. On models with preserved thinking, such as Claude Fable 5.2 or Opus 5.5+, each `thinking` block's `signature` records the system prompt, the tools and every message that came before the block. Your scheme is called keep-tail compaction. The kept turns produced their thinking while the full history was present, so once a summary replaces that history, the prefix check fails on exactly those turns. Leaving their own text untouched doesn't help, because what changed sits above them. Without the `compact-2026-09-04` beta, keep-tail compaction has no append-only client-side form, meaning no way to do it that leaves everything already sent unchanged.